**I didn't save the secret when I created our Anthropic organization webhook endpoint. I can read it back with a get request, right?**

A get or list won't return it. For organization webhooks (beta, Claude API), the `signing_secret` field appears in just two responses: the one that creates the endpoint and the one that replaces the secret. The value starts with `whsec_` and is generated along with the endpoint, and you use it to verify delivery signatures.

If you've lost it, replacing the secret gives you a response that contains the new one. Capture the value from that response and put it in secure storage.